Switching a self-hosted Claude Managed Agents server away from in-memory storage, which a restart erases, involves selecting PostgreSQL and telling the server how to connect to it. Select it by giving `store.backend` (`CMA_STORE__BACKEND`) the value `postgres`. Then supply the connection string yourself in `store.database_url` (`CMA_STORE__DATABASE_URL`), because it is mandatory on that backend and has no built-in value. Pool, polling, migration, and encryption settings belong to this backend alone and don't apply with `memory`.